Gareth builds internal automation and has many MCP tools loaded in Claude Code v2.1.305, which connects directly to the Anthropic API. He keeps getting `Prompt is too long`, though his conversation is short and trimming it has made no difference.

Normally that message means the conversation plus attached files exceeds the model's context window. On v2.1.305, however, with many MCP tools and a direct connection to the Anthropic API, it can hide an unrelated 400 or 422 error from the API. Gareth meets all three conditions, so the real problem may have nothing to do with length.

His next step is to update Claude Code to v2.1.306 or later, which shows the original error. Once he can read the actual 400 or 422 message, he can fix what it names.